Bun's `idleTimeout` is the number of seconds a connection may stay silent before Bun closes it, 10 by default. It matters to the Managed Agents MCP server (TypeScript) in anthropics/claude-quickstarts because, over HTTP, nothing is written to the response while the agent works. Proxies and load balancers close silent connections too. `src/server-http.ts` therefore sends an SSE (server-sent events) keep-alive comment every 5 seconds and sets `idleTimeout` to 30. If a proxy in front of the deploy still cuts long calls, its idle timeout is shorter than 5 seconds or it buffers SSE.